**Has Anthropic published anything about how people at Miro actually use Claude Cowork?**

Yes. Anthropic published a customer Q&A titled "How Miro's champions run their week with Claude Cowork." Miro is the company building a collaborative workspace where agents and teams converge, and Anthropic spoke with three of its employees: Kate Hostetler, Senior Product Marketing Manager; Nicole Judson, Influencer Marketing Manager; and Betty Woods, Scaled Success Lead for Global Programs. According to the Q&A, Claude Cowork spread across Miro on the strength of what these champions were building. That work included an influencer content reviewer, an automated project tracker, and a thought partner that pressure-tests half-formed problems before there is anything to draft.